`400` on the Access Transparency transparency log endpoints (beta) indicates one of these conditions:

- The `anthropic-version` value is empty or names no available version.
- `organization_id` is malformed, or a parent-organization key left it out.
- A query parameter is unknown, or one of the endpoint's own parameters is invalid.
- The Compliance API is not enabled.
- The key covers the whole parent organization, and the Compliance API is enabled for your organization but not for that parent.